**Small one: my Claude Managed Agents agent reformats a single changelog entry per request. Worth adding subagents or workflows?**

No. Simple or single-step agents need neither a roster (a list of other agents to delegate to) nor dynamic workflows (background runs of many agents in phases). The same goes for an agent that answers one question at a time, such as a support agent, as long as answering needs no fan-out to other agents. Every agent in a workflow run uses tokens, and a one-step task has no pieces to spread across them.

Watch the defaults if the agent does carry a `multiagent_20261001` block, for instance to get an advisor: `workflows` and `subagents` are enabled when omitted on create, so set both to `{"type": "disabled"}` for an agent that does its own work. Managed Agents is a beta feature.